# Rollback and Checkpoint Recovery Compared

The command-development skill in the plugin-dev plugin (GitHub repository anthropics/claude-plugins-official) includes a reference file, advanced-workflows.md, that shows two ways for a Claude Code slash command to cope with a failed deployment. Both use the !` syntax, which executes a Bash command from inside the command file. The script names in both examples are placeholders.

**Rollback on Failure** undoes the change. The command notes the previous version, attempts the deployment, and reverts if the attempt fails:

```markdown
Previous version: !`current-version.sh`

Deploying new version...

!`deploy.sh`

if [ $? -ne 0 ]; then
  DEPLOYMENT FAILED

  Initiating automatic rollback...
  !`rollback.sh`

  Rolled back to previous version.
  Check logs for failure details.
fi
```

**Checkpoint Recovery** keeps the progress already made. Its example divides the work into validation, build and deploy, and it logs a line after each stage:

```markdown
## Checkpoint 2: Build
!`build.sh`
echo "checkpoint:build" >> .claude/deployment-checkpoints.log
```

| | Rollback on Failure | Checkpoint Recovery |
|---|---|---|
| What is recorded | The previous version | One log line per step |
| When it is recorded | Before deploying | After each step |
| Response to failure | The command runs `rollback.sh` automatically | The user runs `/deployment-resume [last-successful-checkpoint]` |
| Where the user is directed | The logs | The resume command |

The same reference lists five error handling best practices. A workflow should fail fast by detecting errors early, give clear messages that explain what went wrong, offer recovery options with clear next steps, preserve state for recovery, and provide rollback capability so that changes can be undone. The rollback pattern illustrates the last of these, while the checkpoint log and the resume command illustrate state preservation and recovery options.